**I swapped the Cookbook's `tool_runner` zoom loop for the hand-written one. They're identical, so it has the same limits, right?**

No. In the Claude Cookbook zoom tool notebook, the hand-written Python function `ask_with_zoom_tool_manual`, which lets Claude crop and magnify parts of an image through plain `client.messages.create` calls, matches the `tool_runner` version only in the common path. The two differ deliberately on limits.

The version built on `tool_runner`, the Python SDK's loop helper, bounds iterations at 20. It also bounds pause-turn re-entries, meaning resumptions of a long turn that the server paused, at 5. The manual version has neither bound: it is a `while True` loop that continues until the model stops. Add your own cap before using it in production, since each zoom call adds a model round-trip and the magnified image costs visual tokens.